**Our ticketing MCP server sits on an internal subnet. Will pointing the MCP connector at its URL work once I move to a self-hosted sandbox?**

*I figured self-hosting would put the connector inside our network.*

It doesn't move. In Claude Managed Agents (beta), the MCP connector makes its connections from Anthropic's side. It can only use a server that exposes an HTTP endpoint Anthropic can reach, either directly or through an MCP tunnel, and an internal-only URL with no tunnel is neither.

What does run inside your network is the self-hosted sandbox worker. Make that worker the MCP client, and declare the ticketing server's tools on the agent as custom tools, meaning tools that your own code runs. The worker then handles those calls against the server on your subnet.